One developer maintains two Claude API products for a marina, a berth-booking assistant and a tide-question bot. Neither records token usage, and he wants to guess how often a cached prompt prefix would be reused before its time-to-live (TTL) runs out. His draft compares the average gap between requests with the TTL, a shortcut that ignores burstiness.

Two better methods exist, and what each app records decides between them. The booking assistant logs request timestamps, so it gets a simulated TTL walk: sort the timestamps and count a hit whenever the gap to the previous request is <= TTL. The tide bot has only a daily request count, so it gets the Poisson-arrival approximation, hit rate ~ `1 - e^(-lambda·TTL)`, with lambda in requests per second. Either one beats the average-gap comparison.